Policy library and Gap response process are two groups in the profile of the regulatory-legal plugin, from Anthropic's claude-for-legal repository. The plugin compares new regulations with a user's internal policies and surfaces gaps. The policy library group records which internal policies are indexed, the path to each one and an owner per policy. The gap response process group records who triages, the SLA (service-level agreement) per severity and the downstream owners, which are policy, product and training.